A translation agency's agent was partway through a long multi-step job on a product catalog when the team froze it. The agent is now active again, yet the job hasn't moved, and the developer wonders whether something broke.

Nothing broke. On a self-hosted Claude Managed Agents server, workflow runs that paused along with the agent stay paused after the agent is unpaused, even though the agent's `status.type` is `active`.

To continue a run, send its session a message that asks the agent to resume it, for example "Please resume the catalog translation run." Waiting has a cost, because the time a run spends paused counts toward its time limit. A run left alone can reach that limit and end, and when a run ends after the unpause, the agent can start a turn with no message.